**Stale page, unseen screen: two blind spots when approving calls**

A web page can differ at execution time from how it looked in the driver's most recent state report, and the SDK performs no second check before an approved browser call runs. On a desktop the gap is different: a `left_click` and its input say nothing about what lies at that point, and the screen isn't provided. Both limits apply to approvals in Claude's beta browser and computer toolsets for the Python and TypeScript SDKs, where the approving callable is the `confirm` option.